On Monday morning, a field technician finds himself logged out of Claude on his laptop and phone at once. Last week he moved his personal account's data into his employer's workspace after a Claude Enterprise domain claim.

The sign-out is expected. When a move finishes or the personal account closes, Claude signs the user out on all devices. From then on he signs in through the organization's single sign-on (SSO) provider: he goes to claude.ai, enters his work email, and is redirected to the company's login page. Because he chose "Bring what you can," what moved will be waiting in the organization's workspace.

If sign-in fails, he may not be set up in the company's identity provider yet. His IT admin is the person to contact for help.